Hannah wants Claude to stop launching other sessions and scheduling tasks from her team's Claude Code self-hosted environment (public beta, Team and Enterprise plans). She wrote one deny rule, and some sessions still have the tools.

Those tools belong to Claude Code Remote, the MCP server that Anthropic's control plane attaches to cloud sessions. The control plane registers it under one of three names, depending on how the session was created, and Claude Code matches a rule's name exactly, case included. Hannah therefore needs a server-level deny rule for each name in her settings:

```json
{
  "permissions": {
    "deny": [
      "mcp__Claude_Code_Remote",
      "mcp__claude-code-remote",
      "mcp__bf7c680d-5fdc-5ef4-b4a0-abadb619bf0a"
    ]
  }
}
```

Because these rules name the whole server, they also cover any tools it gains later.